`ZoomMtg.init()` initializes Client View, the full-page option of the Zoom Meeting SDK for Web. In the quick start it receives `leaveUrl`, a `disableCORP` value that auto-detects SharedArrayBuffer, flags for media dependency fixes and cleanup on page unload, a page for external links, and `success` and `error` callbacks.

```javascript
ZoomMtg.init({
  leaveUrl: 'https://yoursite.com/meeting-ended',
  disableCORP: !window.crossOriginIsolated, // Auto-detect SharedArrayBuffer
  patchJsMedia: true,           // Auto-apply media dependency fixes
  leaveOnPageUnload: true,      // Clean up when page unloads
  externalLinkPage: './external.html', // Page for external links
  success: () => {
    // ZoomMtg.join() is called here
  },
  error: (err) => {
    console.error('Init error:', err);
  }
});
```